It is mid-August, and Luis, who owns a US auto detailing business, wants to know which numbers feed his next estimated tax figure.

For a quarterly estimate, the tax-season-organizer skill in Anthropic's Small Business plugin tells Claude to pull a Profit & Loss report (P&L) from the connected ledger. MYOB, NetSuite, QuickBooks, Xero and Zoho Books are treated as peers. The report runs from January 1 of the current year through the last day of the most recently completed quarter, which for Luis is June 30.

Three figures are captured: gross revenue (total income), total expenses (operating expenses, cost of goods sold and the like), and net ordinary income, which is revenue minus expenses. If Luis has no ledger connected, the skill has Claude ask him to upload a P&L as CSV or paste the key numbers.